**Solo developer here. I signed up for Claude Console by myself and wanted to try the Admin API, but I can't create an Admin API key. Am I locked out for good?**

No, there's one step missing. An individual Claude Console account can't create an Admin API key. You first have to set up an organization on the Organization settings page of the Claude Console, at `platform.claude.com/settings/organization`. In a Console organization, creating the key takes the admin role.

The Admin API serves two organization types: Claude Console and Claude Enterprise. Organizations on the claude.ai Team plan don't have it, so a Team subscription wouldn't solve your problem. If your company already has a Claude Console organization, you can use the Admin API with that organization.